Bluenote's AI agents, which are powered by Claude and serve life sciences organizations, can produce very long scientific documents quickly. According to Anthropic's case study on the company, the agents generate complex documents running to multiple hundreds of pages in minutes, and those documents include in-text tables, figures and citations.